**An internal server whose certificate chain needs a loop**

Yusuf looks after the network at a manufacturing company that runs its own private certificate authority (CA). Two of its CAs hold cross-certificates, each certifying the other, and these are installed on the system. One internal server depends on such a certificate, and Claude Code could not establish trust with it.

Claude Code 2.1.316 (October 31, 2026) added an environment variable for this setup, `CLAUDE_CODE_DISABLE_LOOPED_CROSS_CERT_DROP`. It keeps system cross-certificates that certify each other in a loop, for servers whose private CA needs one.

Yusuf first confirms that the server's chain really does need one of the looped cross-certificates, since that is the case the variable was added for. He then uses `CLAUDE_CODE_DISABLE_LOOPED_CROSS_CERT_DROP` on the developer machines that reach the server, after checking with `claude --version` that they run 2.1.316 or later.